**FastMCP in the MCP Python SDK (version 1)**

`FastMCP` is the class that creates a Model Context Protocol (MCP) server in version 1 of the MCP Python SDK. It is imported from `mcp.server.fastmcp`, and a single line initializes the server. The first argument is the server's name, here `"DocumentMCP"`, and the example also passes `log_level="ERROR"`.

```python
from mcp.server.fastmcp import FastMCP

mcp = FastMCP("DocumentMCP", log_level="ERROR")
```

This import belongs to version 1. It fails on version 2 of the SDK, where the class was renamed `MCPServer`.